A developer of a school administration app needs Claude to turn out attendance spreadsheets, parent letters, assembly slides, and printable notices. She has started writing a separate file generator for each format.

Anthropic's pre-built Agent Skills address these formats already. A Skill is a folder of instructions, scripts, and resources that extends Claude, and the pre-built ones are maintained by Anthropic and available to all users. They use the `type` value `anthropic` and short IDs: `pptx` for PowerPoint, `xlsx` for Excel, `docx` for Word, and `pdf` for PDF.

For a parent letter, her Python call to `client.messages.create` would include these arguments:

```python
container={
    "skills": [{"type": "anthropic", "skill_id": "docx", "version": "latest"}]
},
tools=[{"type": "code_execution_20250825", "name": "code_execution"}],
```

The code execution tool is required, since Skills run in its environment, and the model must support that tool.